**Continue in your own chat** is a button at the bottom of a Claude Science chat that someone in your organization shared. Selecting it starts your own chat, where you tell Claude what to do next. A second route is to open a figure or table, click the part you want to ask about, and send a comment, which goes to Claude in your new chat. Both work on a computer, on Team and Enterprise plans without HIPAA compliance enabled.